**Q: Why would searching "AI" at Syracuse bring up painting classes?**

That was a quirk of Syracuse University's old class search, which was keyword-based. The letters "ai" appear inside the word "painting," so a student who typed "AI" got painting classes in the results. Anthropic's case study uses this example to show the limits of the previous system.

Syracuse replaced keyword search with Clementine, a class search tool built on Claude Opus 4.6 that takes natural language queries. With Clementine, a student describes what they want, such as an AI class on Wednesday afternoons, and the tool queries the university's data for results that fit.